# Troubleshooting: an agent sees only one Claude tool call per turn

**Symptom.** A Python agent on `claude-opus-5-6` with hand-written tool handling expects several `tool_use` blocks (tool calls) per response but keeps receiving one.

**Rule out the platform.** Parallel tool use is stable on Amazon Bedrock (bedrock-runtime included), Claude Platform on AWS, Microsoft Foundry, both the Google managed and Anthropic managed forms of Claude Models on Google Cloud, and the Claude API itself. On any of these, availability is not the problem.

**Run a control request.** Start a fresh conversation with a prompt that gains from several tools. Here `client` is `Anthropic()` and `tools` holds `get_weather` and `get_time` definitions.

```python
messages = [{"role": "user",
             "content": "What's the weather in SF and NYC, and what time is it there?"}]
response = client.messages.create(
    model="claude-opus-5-6", max_tokens=1024, messages=messages, tools=tools
)
tool_uses = [block for block in response.content if block.type == "tool_use"]
print("parallel" if len(tool_uses) > 1 else "not parallel")
```

A count above one confirms parallel calls in a clean history, which makes the agent's own message history the next thing to inspect.

**Audit the history.** Two formatting rules keep parallelism working:

1. The results of one turn's calls go back in a single user message, never spread over several.
2. Within that message, no text comes ahead of the `tool_result` blocks. Any text is placed after the last of them.

**Fix.** Correct the code that builds the messages, or hand the job to the SDK Tool Runner, which deals with multi-call responses and formats results automatically. It is the recommended route for most applications. Keeping the manual loop makes sense when the agent needs its own batching, ordering or error handling.